**Windsor.ai for CRM: What the Plugin Is**

Windsor.ai for CRM is a plugin listed in the Claude marketplace. A CRM (customer relationship management system) holds a company's contacts, leads and deals, and the plugin lets a user report on that system and update it from Claude through Windsor.ai. Six CRMs are covered: HubSpot, Salesforce, Pipedrive, GoHighLevel, Zoho CRM and ActiveCampaign.

According to its marketplace listing, a user can ask Claude about new leads, leads by source, pipeline by stage, won and lost deals, leads without follow-up, recent appointments and duplicate contacts.

The plugin is made of four kinds of parts. One connector, named Windsor Crm, connects to mcp.windsor.ai. Seven skills are included: crm-get-started, crm-insights, crm-manage, gohighlevel, hubspot, pipedrive and salesforce. Four slash commands, so called because each name begins with a slash, come with it as well: /duplicate-contacts, /new-leads, /pipeline-report and /weekly-crm-summary. The last part is a single agent called crm-analyst.

That agent is described as a CRM analyst for Windsor.ai. It is meant for multi-step work, and its scope spans all six systems: HubSpot, Salesforce, Pipedrive, GoHighLevel, Zoho CRM and ActiveCampaign. Diagnosing why the pipeline shrank is one example that the listing gives of such a job.